**Q: With Zoom's Web SDKs, HD just comes down to having a fast connection, right? My users have plenty of bandwidth, so they should all see 720p.**

Bandwidth is only one of four factors. The HD Video Resolution guide in the partner-built Zoom plugin (Anthropic's knowledge-work-plugins repository) says HD quality in Zoom SDKs depends on container or viewport size, network bandwidth, SharedArrayBuffer support in the browser, and limits on concurrent streams. The guide marks container size as critical: resolution is adjusted automatically to the size at which the video container is rendered. If that container is smaller than the required dimensions, the video scales down on its own. A user with a fast connection who watches in an undersized container will therefore still get a lower resolution.